# Deciding what to send when updating a Claude Tag Bundle

A Bundle in the beta Claude Tag API has a name, description and instructions, and it grants things such as GitHub repository access and credentials. The right request depends on what is changing. Paths below extend `/v1/organizations/claude_tag/bundles/{bundle_id}`.

**Is it the name, description or instructions?** Use Update Bundle, a `POST` to the base path. Only the fields sent are changed. Null or an empty string clears `description` or `instructions`. Running sessions keep the instructions they began with, and only sessions started afterward use the new ones.

**Is it repository access?** Send `POST` to `/repositories`. The write list and the read-only list are each replaced when sent, preserved when omitted, and cleared by null or an empty list. If a repository changes lists, include both. A newly added entry must be available to the organization.

**Is it a credential?** Send `POST` to `/credentials/{credential_id}`. The identifier stays the same, and so does any field left out. Include the secret whenever the update alters a setting in `auth` or lets the credential match requests it previously did not. Refusal of any field leaves every field unstored.

**Is the object managed in claude.ai?** Some Bundles are, and Update Bundle, Update Bundle Plugins and Update Bundle Repositories return 400 for them. A credential with `read_only` set to true is likewise changed in claude.ai.

**Could someone else be updating too?** On those same three Bundle endpoints, the later of two updates is the one that wins.